**A conversation about prompt caching bills on Claude Opus 4.6**

Dana had the invoice open when Ravi sat down. "Our traffic on Claude Opus 4.6 is mostly cache reads," she said. "What is each prompt caching line supposed to cost?"

"Three rates, all per million tokens," Ravi answered. "Writing to the 5-minute cache is $6.25. Writing to the 1-hour cache is $10. Reading is $0.50, a tenth of the $5 base input price."

"So on Claude Fable 5.2, at $8 input and $40 output, a read would be eighty cents?"

"No, the tenth doesn't carry over. Claude Fable 5.2, Claude Mythos 5.2, Claude Fable 5.1, and Claude Mythos 5.1 charge 2.5% of base input. On Claude Fable 5.2 that works out to $0.20."

Dana checked the arithmetic. "Its base price is higher than ours and its reads are cheaper. What about Claude Sonnet 5.6?"

"That one is $2 input and $10 output, and it's in the 5% group with Claude Opus 5.6, Claude Opus 5.5, and Claude Sonnet 5.5. A read comes to $0.10. Models outside those two groups stay at 10%, which covers Claude Haiku 5.5, priced from $0.10 input and $0.50 output."

"Would we give up context or output length with any of them?"

"Claude Fable 5.2, Claude Sonnet 5.6, and Claude Haiku 5.5 all have a 1M-token window and 128K maximum output. They differ elsewhere. Adaptive thinking, where the model decides how much to think, is always on for the first two, and Claude Haiku 5.5 supports it. Knowledge cutoffs are October 2026 for Claude Sonnet 5.6 and June 2026 for the other two."